Anthropic can be shut out of an Amazon S3 bucket by a rule set for a whole AWS organization. For customer-owned storage in the Enterprise Frontier Safeguards (EFS) beta, the repair in that case is made in the rule itself, which needs to include Anthropic's AWS account. Check for this kind of block, an AWS organization policy, when working out what changed before the bucket failed.